**Can a new message restart a Managed Agents session that hit its budget?**

*Got `budget_reached`. I figured sending another `user.message` saying "keep going" would wake it up.*

It won't. In Claude Managed Agents (beta), a `session.status_idle` event with `stop_reason.type` of `budget_reached` means the session's tracked list cost has reached its budget, and no event you send resumes a session in that state.

Two changes do work: set the budget to a value above the list cost consumed so far, or remove the budget entirely. After either one, the work that the budget paused picks up automatically, with no follow-up event needed. When choosing a new value, note that a budget's amount is in cents, so "500" is $5.